**Q: If I turn `auto_stop` off, won't my self-hosted Managed Agents work items be left without any stop signal?**

Not when a prebuilt worker handles them. In Claude Managed Agents (beta), `ant beta:worker run`, the CLI command that handles one claimed session and exits, posts the stop itself when the session's work ends. So does `handle_item()` on `EnvironmentWorker` (TypeScript: `handleItem()`; Go: `HandleItem()`).

That is why the work poller's `auto_stop` option (TypeScript: `autoStop`; Go: `AutoStop`), which is on by default, should be off in two cases: your loop calls `handle_item()` directly, or it launches a sandbox running either worker and moves on. The off value is `False` in Python, `false` in TypeScript and `param.NewOpt(false)` in Go. If the sandbox runs a worker that you wrote yourself, that worker must post the stop.